For a chess-coaching app, a developer wants a fixed token allowance for the model's reasoning before it comments on a position. The current workaround is a prompt line that asks the model to "think for a while", which changes nothing in the request that the self-hosted Claude Managed Agents server sends.

The server takes this from the model's entry in `models.settings`, the file-only map keyed by model ID. The `thinking` field is the thinking mode that the server requests, and its two values are `enabled` and `adaptive`. The `thinking_budget` field is the budget, in tokens, that the server sends with `thinking: enabled`. A fixed allowance therefore needs both fields:

```yaml
models:
  settings:
    <model-id>:
      thinking: enabled
      thinking_budget: 8000
```

For a model already in the built-in catalog, fields that the entry omits keep their built-in values. A restart of the servers applies the edit.